**A whole toolset, one tool, or a custom tool**

Server evaluation of tool calls in Claude Managed Agents can be scoped three ways. It can cover a toolset through `default_config`, a single tool through its `configs` entry, or a custom tool that your application runs. The first two options exist on `agent_toolset_20260401` and on `mcp_toolset` alike, although on an MCP toolset the consequence is that a third-party service can be called without anyone's review. In each position the value to set is the `auto` permission policy.

```json
{ "name": "write", "permission_policy": { "type": "auto" } }
```